**Q: Does Courtroom5's deadline tool just hand back one generic date, whatever court the case is in?**

It does not, according to the Courtroom5 listing in the Claude marketplace. The listing says that the `deadline_calculator` tool "returns precise procedural deadlines and miss-consequences by state and court level." The results therefore depend on two things, the state and the level of court. They also include more than dates: "miss-consequences" are the consequences of missing a deadline. The description of the deadlines as precise is the listing's own claim. `deadline_calculator` is one of three jurisdiction-aware tools in the Courtroom5 plugin, which serves civil litigants who have no attorney and covers serious civil matters across all 50 US states.